**Our script downloads every Claude Managed Agents session and event, then filters them locally. That was the only way, wasn't it?**

Not after May 6, 2026, when Claude Managed Agents gained additional filtering and sorting options. The filters differed by resource. Sessions could be filtered by status. Events could be filtered by type and by creation time.

If your local logic selects sessions in a certain status, or events of one type or from a certain time, those filters cover the same ground. Managed Agents launched in beta, with all endpoints requiring the `managed-agents-2026-04-01` beta header, so keep sending it on these requests.